A sales team lead wants her dashboard to change the moment a Zoom demo begins or finishes. The developer she asks has code that creates, lists and deletes meetings, but nothing that hears about changes as they happen.

The meeting-lifecycle example in the partner-built Zoom plugin (anthropics/knowledge-work-plugins) says to set up webhooks to receive real-time events for the meeting lifecycle. A webhook here is an endpoint on the developer's server that receives event requests, such as `meeting.started` or `meeting.ended`. The lifecycle example includes a list of key events, a sample payload and a short Express.js handler, but for the full implementation it points to the plugin's Webhook Server Example, the file `webhook-server.md`. The developer should start from that file when building the server.